**What the `@` session typeahead lists**

The `@` session typeahead in Claude Code (v2.1.232 or later) is the picker for naming the target of a cross-session message. It lists your other live sessions on this machine. A session beyond this machine, meaning a cloud or Remote Control session, shows up only after Claude has listed or messaged your sessions beyond this machine. To pick one of those, ask Claude to list them first.